`compare.py` is the script that step 4 of Anthropic's single-agent-loop-kit skill uses to measure a change that turns a subagent into a tool. The eval is first run as the next variant, and a `change.md` is written in that variant's directory, with a first line stating what changed. The new variant is then compared with the last variant that was kept:

```bash
python3 <skill folder>/scripts/compare.py .claude/hillclimb/<flow> <last kept variant> <this variant>
```